**How do I make Claude follow a rule in every chat without retyping it?**

Add it as a standing instruction in Settings. A standing instruction is one saved in Claude's Settings rather than typed into a single conversation, so future chats pick it up. For example, save an instruction that every answer should come as a table, then start a new chat and ask any question. You should get a table, even if you turned memory off for that chat before your first message. By contrast, the same rule typed into one chat likely won't carry over to a new chat with memory off. If the steps in Settings confuse you, ask Claude for help with them.